Priya, a paralegal, wants a particular sentence in a long PDF marked in the right spot, and she wonders whether someone has to work out its position on the page by hand.

For text, nobody needs to. The `/pdf-viewer:annotate` command, which comes with the PDF Viewer plugin in Anthropic's GitHub repository anthropics/knowledge-work-plugins, gives Claude this tip: prefer `highlight_text` over manual `rects` for text. The term `rects` refers to rectangles whose positions are specified manually, whereas `highlight_text` is an annotation type that locates the text itself. The stated reason for the preference is that `highlight_text` finds the coordinates automatically. The command's list of text markup types, which also includes highlight, underline and strikethrough, likewise labels `highlight_text` as preferred. Priya only has to tell Claude which sentence she means.